A purchasing coordinator remembers paying a supplier in crypto recently, but he does not have the exact record number from the accounting system. All he can offer is a description: "the bill for Acme last week".

The `tres-invoice-bill-matching` skill in the TRES Finance plugin for Claude Code tells Claude to accept loosely worded references like that one. Its other examples of loose forms are "INV-123" and "Bill 9988". The `freeText` filter on two TRES queries handles them: `erpInvoices` for invoices and `erpBills` for bills, both drawn from the connected ERP (accounting system). The coordinator therefore does not need the numeric internal ID to begin. Since he has given no transaction hash, the skill also has Claude ask him for the transaction date or an approximate range.